`claude_plugin_served_version_updated` shows up in the Claude Compliance API feed (`GET /v1/compliance/activities`) when a plugin's served version changes. It has three possible causes. An administrator or the plugin's owner chose a version; a saved or synchronized version became the served one; or an accepted library submission was published into the plugin.